# How Claude Code handles large MCP tool results

Tools on Model Context Protocol (MCP) servers can return enough text to crowd a conversation's context, so Claude Code applies several thresholds to their output.

The lowest is only a notice. When any MCP tool output exceeds 10,000 tokens, the transcript viewer displays a warning, and that number is fixed.

The token limit proper is 25,000 tokens by default. Exporting `MAX_MCP_OUTPUT_TOKENS` in the shell before launch changes it:

```bash
export MAX_MCP_OUTPUT_TOKENS=50000
claude
```

This variable governs tools that declare no limit of their own. A tool that sets the annotation `anthropic/maxResultSizeChars` has its text content measured against that value, whatever the variable says. Tools returning image data remain subject to `MAX_MCP_OUTPUT_TOKENS`.

Passing the token limit does not discard the data. A successful result with no image content is written to a file in the session's `tool-results` directory under `~/.claude/projects/`. In the conversation, a message naming the file path takes the result's place, and Claude reads the file when it needs the content.

A character threshold operates alongside the token limit for calls that complete in the foreground. If the tool doesn't declare `anthropic/maxResultSizeChars`, a successful, image-free result longer than 50,000 characters goes to a file regardless of its token count. Raising `MAX_MCP_OUTPUT_TOKENS` leaves that threshold where it is. A call that Claude Code has moved to a background task follows another route: its result arrives through the task notification.